An organization on a Team or Enterprise plan may see Bypass permissions show up among the permission modes of Claude Code in the Claude Desktop Code tab. Pro, Max, and Ultra plans work another way: the user turns the mode on with a toggle in Settings. To keep the mode off on Team and Enterprise, put the value `"disable"` in managed settings under the key `permissions.disableBypassPermissionsMode`.